**Worked Example: Reviewing Anthropic's Incident Response Agent**

More than a year before Deputy CISO Jason Clinton wrote his CISO guide to agentic AI, Anthropic built a Claude agent for incident response. Clinton describes that work as tedious, documentation-heavy and fast-moving, and says most of it can be automated with the right context.

**The tools.** The agent had read-only access to production logs, which contain no PII. It had Slack access to open the incident channel and run the process, and it could draft a Google Doc postmortem after resolution.

**The identity.** Clinton classes the agent as a system service account: a self-contained, single-purpose, least-privilege identity that does exactly one thing for the business, with no human identity attached. His other examples are a ticket triage agent, an autonomous code reviewer and Claude Tag, Anthropic's agent that lets human teams collaborate with agents in shared workspaces like Slack by tagging in Claude.

**The four review questions, with Anthropic's answers:**

- *What untrusted content does it ingest?* None. The inputs were Anthropic's own logs and internal Slack.
- *What actions can it take, and on whose behalf?* This question separates read-only from read/write, notes that tool calls, code execution and network egress each widen the aperture, and asks whose identity each action happens under. The agent's writes were limited to new documents and Slack messages, with no edits, deletes, permission changes or external endpoints.
- *What is the blast radius if it is misaligned?* The worst outcome the team could construct was some mildly sensitive log lines posted into an incident channel that was already locked down.
- *What observability do I have?* Every action landed in Anthropic's SIEM, its security monitoring system.

Clinton says the agent wasn't risk-free, but the team was comfortable with its bounded write surface and full audit coverage.